In a car-repair chat tool, mechanics describe a fault and Claude Haiku 5.5 suggests checks, with `"thinking": {"type": "disabled"}` on every request. The developer added a "dig deeper" button that raises how hard the model works partway through a conversation. Early turns succeed, and the first press of the button fails.

The button performs a per-message effort change, which sets a different effort level at one message in the conversation. When that change selects another level while thinking is off, the Claude API answers with a 400 `invalid_request_error` stating that effort cannot change when thinking is disabled on this model.

Two repairs are available. Removing the per-message change leaves the conversation at the level already in effect. To keep the button, the tool should use adaptive thinking, by leaving out `thinking` or sending `{"type": "adaptive"}`. On Claude Sonnet 5.5, `"between_tools"` also counts as thinking off for this error.